A financial-reporting assistant sends chat turns, nightly summaries and formatting calls to Claude from one workspace. A client has asked for its safety data to go to a bucket, and the developer wonders whether each of those call types has to be opted in separately.

They don't. Enterprise Frontier Safeguards (EFS), which vendors can offer to eligible customers in beta, works at the workspace level: once a workspace has EFS on, it applies to every request in that workspace. The chat turns, summaries and formatting calls are all covered. Requests that should run without EFS belong in a different workspace that has it off.

Encryption follows the same boundary. A customer-managed key encrypts that workspace's data. The key is optional, so a workspace can have EFS on with or without one.